A UX designer is laying out the approval screen for a Model Context Protocol (MCP) authorization server. His mockup shows a large app name and logo with an Approve button. A colleague points out that a lookalike app could publish the same name and logo.

The server uses OAuth Client ID Metadata Documents, where a client's ID is an HTTPS URL serving JSON that includes fields such as `client_name`. For phishing prevention, SEP-991, the MCP proposal created 2025-07-07, says to display the client's hostname prominently. For `https://app.example.com/oauth/client-metadata.json`, the screen should feature `app.example.com`.

SEP-991 also recommends considering additional warnings for new, unknown or localhost domains. Localhost deserves particular care: an attacker can present a legitimate client's metadata URL, bind the same localhost port and intercept the authorization code, which metadata documents alone cannot prevent.